**Q:** Some of our services still run older Claude models that can't take a geo setting. Can one usage query isolate them without me listing every model name?

**A:** Filter on `inference_geos[]=not_available`. Models released before February 2026, meaning those prior to Claude Opus 4.6 and Claude Sonnet 4.6, don't support the `inference_geo` request parameter, so usage reports show `"not_available"` for them in that data residency dimension. Grouping by model then names them:

```bash
curl "https://api.anthropic.com/v1/organizations/usage_report/messages?\
starting_at=2026-02-01T00:00:00Z&\
ending_at=2026-02-08T00:00:00Z&\
inference_geos[]=not_available&\
group_by[]=model&\
bucket_width=1d" \
  -H "anthropic-version: 2026-10-21" \
  -H "x-api-key: $ANTHROPIC_ADMIN_KEY"
```

This uses the legacy Usage and Cost API, which serves Claude Console organizations. New integrations should use the Usage and Cost Analytics API (beta).